A systems administrator asks whether the example could connect to the password-protected remote desktop her team keeps in another office. The example driver in the Computer Toolset Quickstart, from Anthropic's anthropics/claude-quickstarts repository, is a poor match on two counts.

First, it has no VNC password support. It speaks RFB, the protocol VNC uses, only in version 3.7 or newer, and only to a server that offers the `None` security type. Older servers are left out too.

Second, its only encoding is Raw. Each screenshot moves the whole screen uncompressed, about 4 MB at 1280×800, which the README calls "fine on localhost and slow elsewhere". The README also says to keep the passwordless server on localhost and to read "Running a computer toolset safely" in the SDK's tool helper docs before pointing the quickstart at anything else.